**The install name in Claude Enterprise MCP tunnel commands**

The install name of a Claude Enterprise MCP tunnel is `mcp-tunnel` in Helm commands, which also assume a file called `values.yaml`, unless a step states something else. An install that carries a different name uses it instead of `mcp-tunnel` throughout its steps and commands, linked pages included. Installs run through Argo CD or `kubectl apply`, which covers Kustomize, follow the Helm instructions at any point where their own tool is given none.